Premium users of a chess-coaching service get their games analyzed by `claude-opus-5-6` through a per-run model swap. The developer assumed everything else configured beside the stored agent's model would follow along. Two settings do not.

In Claude Managed Agents (beta header `managed-agents-2026-04-01`), a session can replace the agent's model by using the `agent_with_overrides` form:

```json
"agent": {
  "type": "agent_with_overrides",
  "id": "agent_abc123",
  "model": { "id": "claude-opus-5-6" }
}
```

A `model` override inherits neither the agent's `effort` nor its `inference_geo`. With no `effort` in the override, the session runs at the default effort level of the overriding model, here `claude-opus-5-6`. With no `inference_geo`, the agent's pin is cleared for that session.

Both values are applied when present, so the developer adds `effort` and `inference_geo` next to `id` in the `model` object.